**Eleven months after the first customers signed up**

An invoice-matching assistant for plumbing suppliers launched last spring and has been renewing customer credentials in the background ever since. Its developer assumed that this could go on indefinitely.

In Linked billing (Claude Platform OAuth, in beta), a refresh token expires after 1 year. As that date nears, link the supplier again: unlink, then have them approve anew. Tracking each token's age makes it possible to arrange this in time.

The same relink applies to a connection with a refresh token when:

- the refresh token was lost or leaked;
- the response of the code exchange was lost;
- the app's operator service account changed, and the app uses this supplier's OAuth tokens.

Billing through the connection pauses from the unlink until the new code exchange succeeds, so agree on a time with the supplier's Admin or Billing member first.